**Unreturned thinking and missing thinking blocks**

Output tokens can be counted for thinking that you never see, and thinking blocks can stop appearing partway through a Claude API response. Both effects can follow a mismatched strict tool call. That term covers a call under `strict: true`, the setting that makes tool inputs follow the `input_schema`, which either fails the schema or names a client tool the request doesn't contain. The unreturned thinking can use up part of the output token limit.